The `/kb-article` skill, part of the customer-support plugin in Anthropic's knowledge-work-plugins repository, has Claude draft knowledge base (KB) articles so that customers can find them through keyword search. Two of its keyword rules concern wording. Claude is to include exact error messages, on the reasoning that customers copy-paste error text into search. Claude is also to write in customer language rather than internal terminology, so an article says "can't log in" where a support team might say "authentication failure".